A law student opening her first machine-written motion draft at the clinic sees a bracketed line of warning and a note about professional supervision. She asks her professor whether those appear on everything.

The bracketed line does. The output safeguards of the legal-clinic plugin, in Anthropic's claude-for-legal repository, specify this label for every output:

```
[AI-ASSISTED DRAFT — requires student analysis and attorney review]
```

The supervision note is an ethical reminder. Every output includes such reminders, calibrated to the task at hand. The example given is that outputs of `/draft`, the drafting command, remind users about ABA Formal Op. 512 supervision requirements.

The `cold-start-interview` skill writes both standards into the plugin config during the professor's one-time setup, and describes them as not optional and not configurable. For the student, the label states the next steps: she analyzes the draft and an attorney reviews it.